**Plan costs more than we have. Claude API latency search. What's protected, and what gets funded first?**

Protect the reserve for the final re-run, the stage whose numbers get reported. The reserve covers one fresh full pass over the eval plus two rounds of removing each kept change once, which shows each change's share. Cut the plan before you cut that reserve.

With what remains, start on the routes that time a single request, read logs or use counts, and take caching first among them. Next comes the quick first pass over the model configurations, the combinations of model, effort and thinking run on a subset of tasks. Later stages are funded only if money is left after those two.